**I'm pretty new to running AI adoption at my company, and I don't have much time for a big measurement project. What was Anthropic's "Measuring AI Fluency at Your Organization" webinar supposed to teach?**

Its listed topics began with what AI Fluency is and why usage numbers alone don't capture it. On your concern about effort, Anthropic said the webinar, scheduled for October 13, 2026, would cover lightweight ways to start collecting AI Fluency measurements in your own environment. Another listed topic was how to turn what you find into an enablement plan. A simple measurement framework made up of mindsets, access, and task success was on the agenda as well.